**Q: I have logs of subagent calls. How does the single-agent-loop-kit skill use them to see which agents run together, and what if I had none?**

The skill in Anthropic's single-agent-loop-kit includes a script for this. It needs a trace export with one line per subagent call, carrying a trace id, a timestamp and the agent name:

```bash
python3 <skill folder>/scripts/coupling_map.py traces.jsonl
```

The report covers volume, time share, the most common sequences and which pairs run back to back. Add `--exclude <name>` only if the router itself appears as an agent in the file.

Without traces, the audit works out chains from the code, looking for cases where one agent's output is another's required input, and it marks the traffic columns as inferred.